**Do I have to commit the push-reminder hook into every repo our self-hosted Claude Code runners check out?**

No. In a self-hosted environment (public beta on Team and Enterprise plans), you can install the `Stop` hook, which runs when Claude finishes responding, on the runner host. Save the script as `~/.claude/hooks/stop-hook-nudge.sh`, make it executable, and merge this block into `~/.claude/settings.json`. The runner seeds both into every session.

```json
{
  "hooks": {
    "Stop": [
      {
        "hooks": [
          {
            "type": "command",
            "timeout": 10,
            "command": "\"$CLAUDE_CONFIG_DIR/hooks/stop-hook-nudge.sh\""
          }
        ]
      }
    ]
  }
}
```

If you prefer to keep it with the code, commit the script to `<repo>/.claude/hooks/` and change the command path in settings.json to `$CLAUDE_PROJECT_DIR/.claude/hooks/`.